Priya maintains a scheduling tool for a tutoring company and wants it to react when lessons on Zoom begin, end or get recorded. Before writing any handlers, she needs to know which notifications exist and what their data looks like.

The partner-built Zoom plugin in Anthropic's knowledge-work-plugins GitHub repository has a file for this: `partner-built/zoom-plugin/skills/websockets/references/events.md`. It documents the events available via Zoom WebSockets and describes itself as a "Complete reference for events available via Zoom WebSockets."

The file opens with the JSON structure that all events share. It then goes event by event, saying what triggers each one and showing a sample JSON payload for the meeting events, such as `meeting.started` and `meeting.ended`, and for `recording.started` and `recording.stopped`. Priya can read off the field names in those samples to decide what her tool should store for each lesson.